**Q: Quick check: allowed exceptions in anthropics/terraform-provider-anthropic don't need a new tfcompat row?**

Right. REVIEW.md in that repository says that neither allowed case needs a new `tools/tfcompat` row. The two cases are an error moved from apply to plan and a break that comes with a state migration. The row in question belongs to the mutation table, `tfcompattest/toy_test.go`, and reviewers ask for one when CI's `breaking-changes` job missed a break, to show that the class is now caught. For an allowed case the reviewer leaves a non-blocking note instead of a finding. Each case still has its own conditions that the pull request must show, such as a checked-in test that runs a migration on state as the base writes it.